**Loading extra files at launch and adding to Memory quickly**

To have Claude Code load an additional file when it launched, users could, from May 9, 2025, write an `@` followed by the file's path inside `./CLAUDE.md`, as in `@path/to/file.md`. This import feature shipped in version 0.2.107. Adding something to Memory quickly had been possible since April 2, 2025: a message that began with the `#` character did it, a shortcut introduced in version 0.2.54.